A developer is building a sprint-planning board for Zoom. Everyone in the meeting should see the same cards move. Separately, the copy of the board that the scrum master has open in the main Zoom window should be able to send data to the copy running in the meeting.

These are two different features of the Zoom Apps SDK, as laid out by the zoom-apps-sdk skill in the Zoom plugin of Anthropic's knowledge-work-plugins repository. Collaborate Mode shares app state across participants, so it serves the board that the whole team sees. App Communication passes messages between instances of an app, such as between the main client and a meeting, so it serves the scrum master's two copies. An instance can tell where it is from the `runningContext` value that `config()` returns, for example 'inMainClient' or 'inMeeting'.